`tab_id` strings are chosen by your application, not by Claude or the API, in the Claude API's browser use tool (`browser_toolset_20260801`). A valid value is stable, non-empty, at most 4,096 characters long, and free of control characters (newlines included) and Unicode line or paragraph separators. Your automation library's page identifier qualifies, and so does a counter you maintain. One restriction concerns reuse: an identifier cannot be given to another tab while an earlier result still lists a tab with that `tab_id` as open.